Rich, human-like interaction is a requirement for many conversational products, and it depends on replies that engage the person reading them. Engaging responses are what current Claude models give, including Claude Opus 5.6 and Claude Sonnet 5.6, so they suit applications with that requirement. If the same product has a place where brevity matters more, the prompt sent through the Claude API can be written to steer the model toward shorter answers.